Elena builds a study tool for a tutoring company and wants students to see timed lines of text from a recorded Zoom session. She needs to turn the caption file into a list of start times, end times and text.

According to the Zoom plugin's Recording & Transcription guide, in Anthropic's knowledge-work-plugins repository, the VTT (WebVTT) file comes with the `recording.completed` webhook. The partner-built plugin's guide offers a simple parser:

```javascript
function parseVTT(vttContent) {
  const lines = vttContent.split('\n');
  const cues = [];
  let currentCue = null;
  
  for (const line of lines) {
    if (line.includes('-->')) {
      const [start, end] = line.split(' --> ');
      currentCue = { start, end, text: '' };
    } else if (currentCue && line.trim()) {
      currentCue.text += line + ' ';
    } else if (currentCue && !line.trim()) {
      cues.push(currentCue);
      currentCue = null;
    }
  }
  
  return cues;
}
```

`parseVTT` splits the content into lines, starts a cue with `start` and `end` times at each line containing `-->`, appends the following non-empty lines to the cue's text, and closes the cue at a blank line.